Two kinds of fault are named when a Claude Code plugin command warns that a settings file `does not load (...)`. A setting may hold a value that Claude Code rejects, which the parentheses report as `its "<key>" is not valid`. With more than one rejected value, the first setting is quoted and the others are counted, giving text like `its "permissions" and 1 other value are not valid`. Alternatively, the file's outermost value may be something other than an object, an array for instance, and that case reads `it is not a JSON object`.